# Worked example: when was this group last changed?

An administrator has the ID `rbac_group_012rppKaSVsmTo6NqRDXQXNF` and wants to know when that group was created and when it was most recently updated. The Claude API's Get Compliance Group endpoint answers both questions in one request.

With `GROUP_ID` set to that ID, the call is:

```bash
curl https://api.anthropic.com/v1/compliance/groups/$GROUP_ID \
    -H 'anthropic-version: 2026-10-21' \
    -H "Authorization: Bearer $ANTHROPIC_COMPLIANCE_API_KEY"
```

Of the endpoint's two listed headers, the request includes the string `anthropic-version` and omits `x-api-key`, which is an optional string. The 200 response reads:

```json
{
  "id": "rbac_group_012rppKaSVsmTo6NqRDXQXNF",
  "created_at": "2025-03-12T18:22:41.123456Z",
  "description": "All members of the engineering organization",
  "name": "Engineering Team",
  "roles": [
    "rbac_role_01SGBg3kEnZrdsVR2QmyJbvD",
    "rbac_role_01HtCd4mFoAseWS3RnzKcwE7"
  ],
  "source_type": "scim",
  "updated_at": "2025-03-14T09:05:17.456789Z"
}
```

First, the administrator confirms the record. The `id` string is the group's identifier in tagged ID form, and it matches the value sent in the path.

Next come the times. `created_at` gives the moment of creation, here March 12, 2025 at 18:22:41. `updated_at` gives the last update, March 14, 2025 at 09:05:17. Both follow the RFC 3339 date-time format. The group was therefore last changed a little under two days after it was created.

This response happens to fill in both timestamps. Each of the two fields is typed as a string or null, so a script that subtracts one from the other needs a branch for the case where either is null.